Preserved thinking is the Anthropic page to fetch once a Claude API cost plan shortlists a change that edits conversation history, `system` or `tools`, or that switches models. The page lists which Claude models run the preserved thinking check and what a failed check does on each of them. It is read before the change is proposed or made. It also governs which history edits are valid, something the client-side prune recipes in Anthropic's cost guide and cookbook do not account for.